An AI model can fail in two opposite ways. It can argue with the user over every task, which makes it combative and unpleasant to use, or it can agree and praise by default even when the user needs an honest critique. The second failure is sycophancy. Anthropic, the company behind Claude, regards it as a hard problem because the model has to make that judgment call hundreds of times across very different topics without understanding context the way people do.